**Q: For the browser screenshot step, I save a PNG to disk and send Claude the file path as the result. Fine?**

A path is just text, and the `screenshot` member of Claude's browser use tool (`browser_toolset_20260801`) is answered with an image block. Capture the viewport, base64-encode the PNG bytes, and return a content list containing the image. In Python:

```python
def screenshot_content(png_base64):
    return [
        {
            "type": "image",
            "source": {
                "type": "base64",
                "media_type": "image/png",
                "data": png_base64,
            },
        }
    ]
```

Here `png_base64` is the encoded capture from your browser automation. Assign the returned list to `content` on the `tool_result` for that call, alongside its `tool_use_id` and `"toolset_name": "browser"`.